**Q: When I compare Claude models I leave `effort` unset for the "high" runs, because high is always the default. Any problem with that?**

Yes, the default isn't always `high`. `effort`, the Claude API parameter that scales how many thinking and tool-use tokens a model spends, has a default that differs by model. It was `high` on the Opus and Sonnet models used in the Claude Cookbook's cost optimization guide of August 9, 2026, but you can't assume that for every model.

If you leave it unset, two runs you think are matched may be using different levels, which skews your cost and quality comparison. Set `effort` explicitly at each step, including the `high` runs. Omit it only for a model that doesn't accept it, such as Haiku 4.5.